Removing a channel while Claude is still turned on in it is normally refused by the Claude Tag API, a beta limited to Claude Enterprise organizations. The exception is an organization with a restricted compliance configuration, zero data retention being one example. Such an organization gets `compliance_configuration_restricted` on any `POST`, yet its `DELETE` requests continue to be accepted, and it may remove the channel without first switching Claude off.